**Q: Am I right that the Zoom plugin's meeting-metrics example counts distinct people by email? What if there's no email, and how does it get time attended?**

Yes, email comes first. The `calculateMeetingMetrics` function, in the usage-reporting guide of the partner-built Zoom plugin in Anthropic's `knowledge-work-plugins` repository, builds a JavaScript Set keyed on `user_email` and falls back to `name` when the email is missing. The size of that Set is reported as `totalParticipants`. Attendance for each participant is `leave_time` minus `join_time`, converted to minutes. The `participants` array comes from Zoom's meeting participant report.

```javascript
const uniqueParticipants = new Set(participants.map(p => p.user_email || p.name));

const durations = participants.map(p => {
  const join = new Date(p.join_time);
  const leave = new Date(p.leave_time);
  return (leave - join) / 1000 / 60; // minutes
});
```